**A 400 error after turning fallback on or off mid-thread**

Suppose an agent creates a Claude API message thread (beta, conversation kept on the server) without server-side fallback, then enables it on a later continue request. That request fails with a 400 error, and so does the reverse case of removing fallback partway through. Changing the setting's value between requests is allowed, provided the `fallbacks` parameter stays present throughout a thread that began with it. The error code that identifies the add-or-drop mistake is `thread_fingerprint_mismatch`, and you avoid it by deciding on `fallbacks` at thread creation.